Cosine distance is the score attached to each vector search result in the retrieval-augmented generation (RAG) implementation of the Claude Academy course "Building with the Claude API". It expresses how similar a stored chunk of text is to the user's query. A lower value means higher similarity, so the chunk with the smallest distance is the most relevant one. In the course's example, a chunk at 0.71 ranks ahead of a chunk at 0.72.